# Decision record: slimmer responses for a supplier-catalog agent

**Situation.** Our agent calls the Claude Messages API with `claude-opus-5-6` and the web fetch tool to pull part numbers from supplier pages. It relies on dynamic filtering, in which Claude writes and runs code on the code execution tool to filter fetched content before it enters context. That feature is available with Claude 4.6 and later models and Claude Mythos Preview. We keep only the part numbers, yet responses arrive with whole pages in them, because `response_inclusion` defaults to `"full"`.

**Decision.** Send this entry in `tools`:

```json
{"type": "web_fetch_20260318", "name": "web_fetch", "response_inclusion": "excluded"}
```

The parameter needs `web_fetch_20260318` or later. When a completed code execution call in the same response has consumed a fetch result, the nested `server_tool_use` block and its result block are both left out.

**Consequences.**

- The token count does not move. Claude reads the code's output, so the dropped blocks were never what it consumed.
- Raw pages will still appear sometimes. Direct fetch calls, and code execution calls that paused before completing, always come back in full so that we can return them in the next request. Our client must handle them.
- Suppliers occasionally link a ZIP file. For content that is not text, HTML or PDF, a fetch can fail with `content_too_large` when the API estimates that it won't fit the remaining context window. Fetches made through dynamic filtering skip that check.

**Monitoring.** We log `usage`, which holds `input_tokens`, `output_tokens` and a fetch counter. A response with a single fetch shows `"server_tool_use": {"web_fetch_requests": 1}`, and a finished analysis ends with `stop_reason` `end_turn`.